**Stopping instead of inventing a requirement**

A nonconformance report (NCR) is written against a cited requirement, so a finding with no locatable requirement leaves nothing to cite. Claude is instructed to stop the quality chain at that point, which is step 2, rather than make a requirement up to keep going. Halting there counts as a finished and honest result. This rule belongs to `inspection-to-capa`, a skill in the Claude for Manufacturing plugin that Anthropic publishes in the anthropics/claude-plugins-official repository.